# The three stages of a deferred shutdown on a Claude Code self-hosted runner

A self-hosted environment runs Claude Code cloud sessions on runners inside your own network. The feature is in public beta on Team and Enterprise plans. Normally a runner that receives `SIGTERM` begins a graceful shutdown, called a drain, straight away. The `--defer-shutdown-max-min <n>` flag, which requires Claude Code v2.1.238 or later, postpones that drain so a runner you are restarting can go on serving its sessions for as long as `n` minutes.

The first `SIGTERM` or `SIGINT` closes the runner to new work. It keeps the sessions it already holds, and it continues polling so that the control plane doesn't requeue them elsewhere. Counting from that signal, three stages follow.

**Stage one: the `n` minutes.** Sessions are served as usual, and `--startup-timeout-min` and `--kill-session-after-min` are still enforced. Idle sessions stay put unless `--release-idle-session-min` is also set. With that flag, a session whose user has been idle for the configured time is released, except for a session you hold.

**Stage two: release.** Once the `n` minutes are used up, every remaining session is released whether it is idle or not. A session in the middle of a turn is given time first: the runner waits for the turn to end, then up to 60 seconds more for the turn's background tasks. A released session resumes on a fresh runner when its user next sends a message.

**Stage three: drain.** The post-release grace begins at the moment the `n` minutes end. It lasts 75 seconds at default settings, or `--drain-wait-sec` plus 15 seconds when `--drain-wait-sec` is above 60 seconds. Whatever sessions remain when it expires are drained, and the control plane requeues each of them to another runner right away, without waiting for a user message.